A help desk technician named Marcus is asked to connect his company's Microsoft logins to Claude. Before he starts, he needs to know whether his accounts carry enough permission or whether someone else has to join him.

Configuring single sign-on (SSO) for Claude with Microsoft Entra ID as the identity provider takes a role on each side. In Claude, a Team or Enterprise plan requires the Owner or Primary Owner role, while a Console organization requires the Admin role. In Entra, the work requires the Global Administrator or Application Administrator role.

Marcus's company is on an Enterprise plan. He is an Application Administrator in Entra, which covers the Microsoft side, but he is neither Owner nor Primary Owner in Claude. He schedules the session with the Primary Owner so that both role requirements are met.